A compliance team looking for work to bring to Claude could start with screening and escalating know-your-customer and anti-money-laundering (KYC/AML) cases, or with AI governance and vendor review. Drafting policies and comparing them across jurisdictions is another candidate, as are audit response with gap analysis and the preparation and review of regulatory filings. All five appear under compliance and regulatory work in the Claude for legal adoption roadmap, a guide from Anthropic, which says Claude can improve accuracy and timeliness across a compliance program.